**What should I gather before I sit down to submit my MCP server to the Claude Connectors Directory?**

Have these on hand before opening the developer portal at claude.ai/directory/manage:

- Your documentation URL
- Your privacy policy URL
- Your connector's icon
- Carousel screenshots, only if you're submitting an MCP App

An MCP App is a remote MCP server that surfaces interactive UI, and its directory listing shows a carousel of 3–5 PNG screenshots at least 1000px wide. A remote server that isn't an MCP App can skip that item. The Listing step also asks for a support contact, so decide on one beforehand. When you're ready, select **Submit new** and choose **MCP connector**.